A team's goals, projects, and history are the three things that AI agents in Asana start with, as the company's Claude Marketplace listing tells it. The listing gives a single reason for this starting context, which is that everything in the work management platform runs on one foundation. That foundation is called the Asana Work Graph.